**Q: Am I right that exporting a Zoom Contact Center flow sits under the flow read scope rather than the write one?**

Yes. In the classic OAuth scopes reference that ships with the Zoom plugin for Claude, Export a flow is associated with `contact_center_flow:read:admin`, described as "View all contact center flow information". Seven APIs are listed for that scope: List flows, Get a flow, Export a flow, List entry points, List flow's entry points, List the closures' flows and List the business hours' flows.

Importing goes the other way. The same reference places Import a flow under `contact_center_flow:write:admin`, alongside editing, publishing and deleting a flow.